The `defaultModel` key, which chooses the default model in Claude Desktop on third-party (3P) 20.24353.0 or later when `inferenceModels` is unset, matches more than one exact string. A Claude model ID such as `claude-sonnet-5` also matches the provider's ID for that model when it carries a date or a prefix, and `global.` counts as one of those prefixes. An administrator who wants sessions to start in one geography enters the provider's full ID instead:

```json
{
  "defaultModel": "eu.anthropic.claude-sonnet-5"
}
```